`RequestOptions`, from `com.anthropic.core` in the Anthropic Java SDK, can switch on response validation for one request. Response validation is the upfront check that a Claude API response is completely well-typed. Build the options with `responseValidation(true)` and pass them as the second argument to `create`. The same setting on `AnthropicOkHttpClient.builder()` makes validation the default for all method calls.

```java
// One request
Message message = client.messages().create(
    params, RequestOptions.builder().responseValidation(true).build());

// Default for the client
AnthropicClient validatingClient = AnthropicOkHttpClient.builder()
    .fromEnv()
    .responseValidation(true)
    .build();
```